Campaign, pricing, inventory, catalog, and analytics systems are what a store-side agent on Claude has to reach, and in the reference design it does so through a dedicated backend interface. Its skills number five and span marketing campaigns, pricing and promotions, catalog and listings, inventory and operations, and performance insights. The agent with this setup is the merchant agent, built for store operators in the open-source Claude for commerce blueprint.